**What does a whole request look like in the Python SDK if I want a summary with sources? I keep seeing fragments.**

A complete call to the Claude Messages API has one user message whose `content` is a list: first a `document` block with citations enabled, then a text block with your instruction.

```python
client = anthropic.Anthropic()

response = client.messages.create(
    model="claude-opus-5-6",
    max_tokens=1024,
    messages=[
        {
            "role": "user",
            "content": [
                {
                    "type": "document",
                    "source": {
                        "type": "text",
                        "media_type": "text/plain",
                        "data": "Plain text content...",
                    },
                    "title": "Document Title",
                    "context": "Context about the document that will not be cited from",
                    "citations": {"enabled": True},
                },
                {"type": "text", "text": "Summarize this document."},
            ],
        }
    ],
)
print(response)
```

The `source` supplies the citable text, while `title` and `context` are optional. To cite a PDF or an uploaded file, change only `source`. All active models support citations.